# Self-test: pauses and sessions after a database restore

These questions cover self-hosted Claude Managed Agents. An answer follows each one.

**1. You deleted a session an hour after the backup, then restored that backup. Where is the session?**
It is back. Deletes, archives, pauses and forced stops that followed the backup are all undone, and an administrator keeps sandboxes from starting until they are repeated.

**2. An agent shows `status.type` of `pausing` before the restore. Do you note it?**
Yes. Both `pausing` and `paused` count when you read all pages of `GET /v1/agents?include_archived=true` as an administrator.

**3. You could read that list only after the restore. Is pausing the agents it shows as paused enough?**
No. Pauses made after the backup are missing from it, so pause all agents, including archived ones.

**4. A `running` session rejects your delete. What now?**
A `running` session refuses both archive and delete. Pause its agent and retry once the agent is `paused`.

**5. Can an `idle` session block you?**
It can refuse the archive when it has a queued message. The remedy is the same pause and retry.

**6. Why not interrupt the session instead?**
An interrupt can let the agent answer a queued message again.

**7. When do you unpause an agent that you paused only to archive its session?**
Unpause it after the last archive and delete, provided that you read the list before the restore and neither noted nor archived that agent.

**8. What else is redone at this stage?**
Repeat each forced stop, and archive every session that ended after the backup.